**Rendering components and the cart from the commerce-agents shopping agent**

A host that displays output from the anthropics/commerce-agents shopping agent can receive a component while its call is still streaming, receive the same component as a validated and enriched payload, and get the entire cart once a write has happened. The `shopping_agent_runtime` package covers these cases with separate event types: `ui_partial` for the component in progress, `ui` for the validated payload, and `cart_update` for the cart. All the event types are listed in `commerce_common/streaming.py`.